A systems administrator at an accounting software firm manages mostly Windows machines, and the developers use Windows laptops. He wants Claude Code cloud sessions to execute in-house and wonders whether he must replace any of it.

A Claude Code self-hosted environment (public beta, Team and Enterprise plans) executes sessions through a runner, a process deployed on a host the organization operates. That host has to be a Linux or macOS host or container. Windows isn't supported as a runner host, and the way around this is to run the runner in a Linux container.

The laptops can stay as they are. The operating system limit applies to the runner host only, and developer workstations aren't affected because sessions start from claude.ai in a browser.